# Test plan: picking an effort level for a former Claude Opus 4.6 workload

**Background.** A Python job calls the Claude API on `claude-opus-4-6` with `thinking={"type": "enabled", "budget_tokens": 10000}` and `max_tokens=16000`. That is extended thinking, where the caller chooses the budget. It still runs on Claude Opus 4.6, as it does on Claude Sonnet 4.6 and Claude Mythos Preview, but it is deprecated on the Claude 4.6 models. Adaptive thinking, in which Claude decides how much to reason, reliably did better in Anthropic's evaluations, so moving is worth considering.

**Request under test.** The candidate follows Anthropic's Python migration example. The model changes to the latest Opus, the budget disappears, an effort setting appears, and `max_tokens` stays at 16000.

```python
client = anthropic.Anthropic()

client.messages.create(
    model="claude-opus-5-6",
    max_tokens=16000,
    thinking={"type": "adaptive"},
    output_config={"effort": "high"},
    messages=[{"role": "user", "content": "..."}],
)
```

**Variable.** Only `output_config.effort` changes between runs, because it now controls thinking depth. The value `high` above is an example, not a translation of 10,000 tokens. Do not derive a level from the old budget. Take Anthropic's recommended effort levels as the starting point, then compare levels on the job's own evaluation set.

**Measurements per level.**

1. Accuracy on the evaluation set.
2. The number of responses that end with `stop_reason: "max_tokens"`.

**Handling truncation.** Thinking and response text share the `max_tokens` limit, and effort guides depth without guaranteeing a token count. When a run shows `stop_reason: "max_tokens"`, there are two remedies: raise the limit, or drop to a lower effort level. Record which one was applied, and rerun that level before comparing its accuracy with the others.